**A six-stage path from data rules to personal benchmarks**

A learner begins by planning how to collaborate with AI and deciding what data they are comfortable sharing. Next comes supplying context and goals that carry over from one session to another, followed by seven habits for better results. The learner then practices handing over whole workflows (working agentically), explores how far Claude's evolving capabilities reach, and finishes by setting a personal benchmark. These six stages are the sections of the Claude Academy course AI Fluency for Scientists (beta).